Sign-in routing, on the Identity and access page of the Claude for Government tenant view, is where a tenant administrator creates routing rules. For each rule, pick the people it covers and the organization they should go to, then select Add rule. The rules are evaluated from top to bottom, and the first one that matches decides. Routing people by group calls for directory sync.